Migrating to Claude Haiku 4.5 was what Anthropic recommended to Claude Platform developers in a deprecation announcement on February 19, 2026. They had until April 20, 2026, the date for which the older model's retirement was planned. The deprecated model was Claude Haiku 3, which appears in application code under the ID `claude-3-haiku-20240307`.